**New to this. How do I set up a scheduled task in Claude?**

Tell Claude what the task is and how often it should run, for example a channel readout every Monday. Review what Claude proposes, then click **Schedule**. A scheduled task is work that Claude runs for you on that regular schedule.

Sometimes Claude doesn't propose a schedule. In that case, open **Scheduled**, click **New task**, and then click **Create with Claude**.

After the task exists, open it and check its approval mode, because scheduled tasks have their own mode and a new one may be set to act without asking. Any folder or file you name in the task should be one Claude can open through your connectors, its links to tools such as Google Drive.